A market-research agent needs helper scripts, and the developer considers letting them call Claude directly with the company's own key, tucked away in secret storage.

Claude Managed Agents (beta) advises against it: an agent should not get a Claude API key or a Claude API access token, and a vault does not change that. A vault conceals the value, yet code in the sandbox can still use the credential to call the Claude API. It could do anything the credential allows, such as start sessions, delete sessions, or use web search and web fetch. Those calls bypass the agent's tool settings, its approvals and its budget.

The network adds one condition. In an environment with `limited` networking, such calls are possible only when `allowed_hosts` lets the sandbox reach `api.anthropic.com`. The developer keeps Claude credentials away from the agent.